AES can now generate in about an hour the audit reports that took two weeks to complete, using Claude on Google Cloud. Anthropic's case study on the energy company describes the change as a 99% reduction in audit time. It adds that the reduction allows AES to conduct more frequent and thorough safety checks across its expanding renewable energy assets.